Priya runs IT for a logistics firm and already manages the company's Claude desktop deployment centrally. She tested a Google-billed connection on her laptop and was about to export a configuration file and push it to every machine.

Because her organization uses the Enterprise Admin Console, she enters the connection there instead. The provider is Claude Models on Google Cloud (Anthropic managed), the Claude API operated by Anthropic and billed through Google Cloud. On claude.ai she switches to the deployment's organization, opens **Organization settings > Desktop 3P > Connection**, and selects that name as **Inference provider**. She fills in **Google Cloud project ID** and **Claude workspace ID**, sets **Credential kind** and its fields, clicks **Save changes**, and onboards users.

Before saving, she checks whether the console also manages Claude Code outside Claude Desktop or Claude for Microsoft 365, since neither works through this connection.